A developer building a recipe-planning app has already signed in to `ant`, the command-line tool for the Claude API, with `ant auth login`. She now wants to send one hand-written HTTP request from her terminal to see the raw response, and she assumes that she needs a separate secret for it.

Her existing login is enough. The credentials from `ant auth login` can be used to call the Claude API with `curl` or with another HTTP client. She prints the access token of her active CLI profile with this command:

```bash
ant auth print-credentials --access-token
```

She then sends that token as a bearer token in the `Authorization` header of her request. The same approach holds if she later swaps `curl` for a different HTTP client. For requests that run in CI, Workload Identity Federation is the method to use.